Every Friday, the developer of a veterinary clinic's visit-note assistant pastes token counts from server logs into a spreadsheet. She is trying to guess whether the Claude API can absorb three more clinics, and the spreadsheet never shows how near the limits the busiest moments came.

The Claude Console already draws this picture. Its **Usage** page, at `platform.claude.com/spending/api-usage`, is where an organization monitors rate limit usage. Alongside token and request charts, it has two separate rate limit charts: **Rate Limit - Input Tokens** and **Rate Limit - Output Tokens**. Each plots metrics for a given rate limit, such as the limit for one model.

With those charts she can see how much headroom is left for growth, spot when the clinics hit peak use, work out which rate limits to request, and learn how to improve her caching rates.